**Q: If the defendant broke a statute, that's all I need for negligence per se on the claim chart, right?**

No, the violation is only the first of four baseline elements. The claim-chart skill in the Litigation Counsel plugin of Anthropic's claude-for-legal repository begins its negligence per se template with the defendant's violation of a statute, ordinance, or regulation. It then requires that the violation proximately caused the plaintiff's injury. The plaintiff must also be in the class of persons the statute was designed to protect, and the harm must be of the type the statute was designed to prevent. Like every template in `element-templates.md`, this list is a baseline rather than controlling law, and it should be confirmed against the jurisdiction's pattern instruction or governing statute before mapping.